**Decision guide: delete the shape or keep it?**

Claude meets two kinds of placeholder when it populates a PowerPoint template under the pitch-deck skill, part of the Pitch Agent plugin in Anthropic's financial-services repository. They call for opposite handling.

**Is the shape brightly colored (yellow, orange), with white or light guidance text such as "Insert X here"?** It is an instruction box. Delete the whole shape, then create new content with production formatting.

**Does it belong to the slide master or layout, use neutral theme colors and read "Click to add text"?** It is a layout placeholder. Keep the shape and replace only its text.

**Is it unclear?** Check whether the shape exists on an empty slide from the same template. Layout placeholders persist there, whereas instruction boxes are regular shapes.

Mishandling an instruction box produces what the skill calls Anti-Pattern 1, populating data into placeholder boxes: the guidance text is swapped for real data while the colored box stays. The box is itself the placeholder and only signals what content belongs there. Large colored rectangles full of data text on a populated slide are the telltale sign.

Removing such boxes is one of six MUST requirements that hold regardless of template, with the main body set in dark text on a light background per the template. The other five are sufficient text contrast, real table objects instead of tab-separated text, pasted charts and tables that fill their designated area, consistent formatting, and content inside the slide edges.

For replacement content, the skill's contrast examples are white or light text on dark blue, dark green or black, and black or dark text on white, light gray or light yellow. A footnote box is about 32.5cm wide on 16:9 slides and about 24cm on 4:3.